**The cost of accepting every organization's keys**

Opening Claude Code cloud sessions to keys from all organizations removes a safeguard for the whole claude.ai organization that runs them, not only for one developer. Other organizations' credentials stop being blocked in products that include code execution in Claude chats, Claude Tag in Slack, Cowork cloud sessions (started by a person, a schedule, or a trigger), and Claude Code cloud sessions and cloud scheduled tasks. For that reason, it isn't recommended to turn on the setting responsible, **Allow API keys and sign-ins from any organization**.